Two volunteers at a community radio station run the same C# tool, which turns show transcripts into episode summaries with Claude. One set it up last spring and the other set it up this week, and they wonder whether the later install talks to a more recent edition of the Claude API.

The install date does not decide it. Each request to the Claude API uses an API version, a label such as `2026-10-21`, and the Anthropic C# SDK sends whichever API version was current on the release of its own major version (the first number in a version like 13.0.0). The two copies should compare their `Anthropic` package references. Matching major numbers mean matching API versions, no matter when each copy was set up. Different major numbers can mean different API versions; for example, 13.0.0 is the first release to use `2026-10-21`.